Passive consumption of AI output is not how a student builds a career skill. Two things are required instead when an AI such as Claude is the coach: goals that are specific and practice that is active. Claude Academy lists this among the key takeaways on skill building in the lesson "AI in career planning," which belongs to its AI Fluency for Students course.